Harvey, the Claude-powered legal AI platform, is said by its Claude Marketplace listing to give legal teams "a direct path to handling complex legal workflows with purpose-built AI." The listing adds that everything Harvey does stays grounded in three kinds of material: the firm's own documents, its precedents, and trusted legal sources. Both statements are the provider's description of the product.